An author whose Model Context Protocol (MCP) proposal is picked for a Core Maintainer meeting gets an invitation two weeks ahead, as does the proposal's working group lead or sponsoring Core Maintainer. The agenda and links to the proposals go out then, after release managers and Core Maintainers have chosen the ready ones. Reviewer comments arrive on the pull request during the final week, when authors and sponsors answer them and work out which questions need discussing. These are the two pre-meeting steps of the formal review of a SEP, MCP's name for such a proposal.